Finding the root cause of a problem, mapping a data pipeline and performing impact analysis are tasks that the DataHub Skills plugin for Claude assigns to a single skill. That skill also serves users who want to trace data dependencies, explore lineage in DataHub, or see how data flows from one system to another. Its name is `datahub-lineage`.